**Q: Users say our chat feels slower to start since we switched Claude models, but my TTFT metric improved. Who's wrong?**

Possibly neither. TTFT (time to first token) and first visible output are separate measurements. A Claude model that thinks before its first output gives a later first visible output, even when its TTFT is shorter than the previous model's. Your metric can improve while the user waits longer for something to read.

Check whether the new model thinks up front on these requests, and track time to first visible output as its own number, since that is the wait your users describe. For the overall choice between models, compare seconds per completed task on your eval.